A data engineer wants Claude usage in the company's internal BI tool, refreshed by a nightly job, instead of screenshots from a dashboard.

The Claude Enterprise Analytics API provides that programmatic access. It returns ranked lists of users by tokens used or dollars spent, and usage and cost trends over time broken down by product, model, RBAC group (the role-based access control groups), context window, region, or service tier (standard vs. fast).

Date limits shape the job's design. Each request can span at most 31 days, must start within the last 365 days, and can't start earlier than January 1, 2026. To load a full quarter, the engineer splits it into several requests of 31 days or fewer and joins the results on her side.